Quotes and confirmed customer orders pile up quickly for a sales manager at a furniture wholesaler. He wants to record new orders, see the full list, remove ones entered by mistake, and revise or discard quotes, all inside Zoho Books.

The Claude marketplace's Zoho Books plugin, which connects MCP to Zoho Books for automated billing and finance workflows, offers tools for both record types. Three handle sales orders: `create_sales_order`, `list_sales_orders` and `delete_sales_order`. Two handle estimates: `update_estimate` and `delete_estimate`. Going by those names, he could create, list and delete sales orders, and update or delete estimates. Two of these five tools delete records, which makes the listing's warning relevant: plugins should come only from trusted developers, because Anthropic cannot verify that their tools will work as intended or that they won't change.